**Narrowing a wildcard block for a Claude Tag credential**

A wildcard in a block entry may be what covers your credential's host. To find it, go through the domain entries of each listed Bundle, remembering that approval-required entries also show up as block entries. Before editing, confirm that lifting the block is safe everywhere the entry's Bundle applies. Then replace the wildcard with just the hosts that must remain blocked, or delete the entry if there are none; use claude.ai if the API refuses. A host you don't need can simply be dropped. This resolves the `400` that the Claude Tag API (beta, Claude Enterprise organizations only) codes as `credential_host_restricted`.